**Lookups and browsing in the Datarails FinanceOS connector**

The Datarails FinanceOS connector, listed on Claude's plugin marketplace, offers lookup and browsing functions alongside its analysis of finance tables. Through Claude, users can look up FX (foreign exchange) rates and DR.GET Excel functions. They can also browse three parts of their Datarails setup: the company profile, the filebox and the org structure. The connector is read-only and never alters financial data in Datarails.